**Audit checklist for client assertions in Sign in with Claude (beta)**

A client assertion is a short-lived JWT that an identity provider issues to your back end. The back end sends it to prove that a request to `auth.claude.com` comes from your app. Use these checks on a confidential OAuth app's **Client authentication** tab in the Claude Console. The feature is in beta, so parameters and behavior can change.

**Is the right issuer selected?** The **Identity provider** field should name the issuer that signs your back end's tokens, for example AWS, Google Cloud, or Kubernetes. If it's missing from the list, click **Register a new issuer**, fill it in, and click **Register**. Some other OpenID Connect (OIDC) provider is usable as a federation issuer only if you can set the audience of its JWTs.

**How many workloads match?** The **Subject pattern** is compared with the token's `sub` claim, and claim conditions under **Advanced match options** are the alternative. `auth.claude.com` accepts any token from your identity provider that fits, whichever workload it was issued to. If a pattern matches the sign-in service and also an unrelated batch job, tokens for both satisfy it. Narrow the match as far as the back end allows.

**Does `aud` match exactly?** After you click **Save**, the tab displays the **Expected audience**. Compare it with the `aud` claim in a freshly issued assertion. The identity provider must put exactly that value there.

**How long does an assertion live?** An intercepted assertion works for whoever holds it until it expires. The lifetime has to be within the issuer's maximum lifetime, 1 hour by default, and it should be kept short.